An accountant studying for a part-time degree has a vague request: he is falling behind in a statistics course and wants help, but he isn't sure whether he needs a plan, practice or explanation. Among the five skills in the Studytote plugin for Claude, study-coach is the broad one. The listing describes it as how to tutor a student with Studytote. It is meant for whenever a student asks for help with a course, homework, an assignment, an exam, flashcards or a study plan, under one condition: the Studytote tools must be available. His open-ended plea about a course falls within that list, so study-coach applies as long as the Studytote tools are available to Claude.